An API key restricted to a single organization does not receive the settings that describe the whole parent organization when it reads effective organization settings from the Claude Compliance API (`GET /v1/compliance/organizations/{organization_id}/settings`). Only keys without that restriction get them. The settings concerned are `centralized_management_enabled`, `connector_domain_guard_enabled`, `identity_providers`, `organization_creation_blocked` and `verified_domains`. Without a verified domain on the parent organization, neither `connector_domain_guard_enabled` nor `organization_creation_blocked` can be true.